**Size and depth limits in the Zoom plugin's skill format guidelines**

The skill format guidelines of the partner-built Zoom plugin, part of its CONTRIBUTING.md in anthropics/knowledge-work-plugins, set two structural limits. SKILL.md, the entrypoint file of a skill directory, should stay under 500 lines, with details moved into `references/`. The directory structure should use at most 3 levels, and the guidelines illustrate that maximum with the path `skill/references/file.md`.